**Handing AWS CLI credentials over to cURL for a Claude call**

Your AWS CLI may already be configured while the shell has no `AWS_ACCESS_KEY_ID`, `AWS_SECRET_ACCESS_KEY` or `AWS_SESSION_TOKEN` defined. A cURL request to Claude on Amazon Bedrock is signed with the credentials held in those environment variables, so they have to be filled in first. Copying keys by hand isn't necessary, since one line populates the variables from the AWS CLI's configuration using the `export-credentials` subcommand of `aws configure`:

```bash
# Set the variables from your AWS CLI configuration
eval "$(aws configure export-credentials --format env)"
```